Under the proposal-builder skill in Anthropic's small-business plugin, Claude is told to flag any proposal terms that are weaker than the ones the owner usually uses. The skill's example is a deposit: if the owner's standard is 50% and the current proposal says 25%, that gap is worth saying out loud before the proposal goes to the customer.